**Foundry rejects my `uprof_` ID with `invalid_request_error`. The ID is well formed. What else should I look at?**

Check the link between your organizations. Microsoft Foundry deployments hosted on Anthropic validate the user profile ID, which attributes a Claude request to one of your end customers, on every request. Two organizations are involved: the one that holds your Foundry resource and the one that created the user profile. If the first isn't linked to the second, the check fails and the request returns a `400` error of type `invalid_request_error`, even though the ID's format is correct.

Find out which organization created the profile, then confirm that the organization holding your Foundry resource is linked to it.